# Incident review: duplicate agents and a key that stopped working

This review of a fictional team's deployment pipeline shows how three Claude Platform changes from August and September 2026 affect automation.

**Background.** The team defined its agents, environments, and memory stores as files in a repository. It used `ant apply`, which arrived in version 1.30.0 of the `ant` CLI on September 3, 2026. The command creates and updates those resources, along with skills and deployments: you describe each one in a file, run the command, and approve the plan it prints.

**Finding 1: CI created a second set of agents.** An engineer ran `ant apply` on a laptop and did not commit the lockfile that the command wrote. The lockfile, `claude-lock.json`, is what makes later runs, local or in CI, update the same resources. Without it, the CI run created new ones. The corrected routine commits the file:

```bash
ant apply
git add claude-lock.json
git commit -m "Update Claude resources"
```

**Finding 2: the pipeline lost access when the engineer left.** CI held the engineer's personal key. Personal keys and service account keys were added to the Claude Console on August 27, 2026. A personal key acts as its owner, with the owner's permissions, and stops working when that person leaves the organization. The team moved CI to a service account key, which acts as a service account and stops working when that account is archived. Admins can also track usage for each account more easily with these keys. Workspace API keys remained supported, as a legacy option.

**Finding 3: a reporting script omitted a header.** The script called the Claude Enterprise Analytics API without `anthropic-version`. On September 1, 2026, the guide for that API began showing the header, which belongs on every request, as in the rest of the Claude API. The team added it.